**A reviewer can be locked to read-only tools, but a test-writing agent has to create files and run them. What keeps it in its lane in Claude Managed Agents?**

Its `system` prompt does. A test-writer specialist in a multiagent session (beta) keeps its write and run tools, so the boundary is written as an instruction: no edits to non-test code, and code under test that looks wrong gets reported instead of changed. The prompt also defines what comes back, namely pass/fail, the relevant output and the paths of the files it added. As a Python argument to `client.beta.agents.create(...)`:

```python
system="Write focused tests for the behavior you are given, run them with the command you are given, and report pass/fail, the relevant output, and the paths of files you added. Do not edit non-test code; if the code under test looks wrong, report that instead."
```

The fix stays with the lead agent.